# Troubleshooting skill and plugin review in Claude Team and Enterprise organizations

These entries cover the review of skills and plugins that users submit to a Claude organization's library.

**"I can't review a colleague's request."**
Reviewing is limited to Owners and to people whose role has Libraries set to "Can manage." If you qualify, submissions are on the "Requests" tab of Organization settings > Plugins & skills.

**"I clicked 'Publish to org' and no request was created."**
This is expected for reviewers. If you are an Owner or have Libraries set to "Can manage," your own items bypass review and are published to the organization library right away. The exception is timing on Enterprise plans with Skill and plugin security scanning on, where your item is published once it passes the scan.

**"This submission can't be approved."**
Look at its scan result. Enterprise plans with Skill and plugin security scanning enabled check every submitted version for malicious content automatically. A version that fails stays unapprovable until the author fixes the problem and submits again.

**"The author says they fixed it, but the files look unchanged."**
You are reviewing the fixed version that was submitted. Changes to the author's own copy don't reach the organization until the author submits a new version and it is approved, so ask them to resubmit.

**"The submitter doesn't know about the duplicate I mentioned."**
The **Possible duplicate** tag, shown when a submission looks like something the organization already has, appears only to reviewers. It is a note and never prevents approval.

**"We never see duplicate tags."**
No setup is required, so there is nothing to switch on. The checks simply don't run for organizations with HIPAA, zero data retention, FERPA, or customer-managed keys.